**A Claude Duet session was moved over from another product, and the exported transcript lacks Claude's earlier replies. Did my pagination skip a page?**

Confirm that you paged until `next_page` was `null`, but the gap itself is expected. Compliance API transcripts of Claude Duet sessions leave out Claude's earlier turns when a session was moved from another product. They omit other content too, including:

- Claude's side of voice calls
- Helpline and election information banners
- Memory, internal tools, and many other tools' inputs and results

That list isn't exhaustive, so treat a Claude Duet transcript as a partial record of the conversation. These sessions are in beta, come from the remote session endpoints with `product_surface` `claude_duet`, and are available only to Claude Enterprise organizations.